**Nothing in my middleware functions refers to the HTTP client or to the other middleware. How does the Anthropic SDK get a request onto the network?**

The SDK links the functions into a chain. Each middleware is given two things among its parameters: the outgoing request and a next handler. For most of the chain, the next handler is the following middleware. For the last middleware, it is the step that sends the request with the HTTP client.

With middleware A registered ahead of middleware B, the SDK passes the request to A, A forwards it to B, and B forwards it to the HTTP client. The response retraces the route backward: it reaches B, then A, and then the SDK. Each function only calls the handler it was given.